Generative AI use within their teams was reported by 87% of general counsel, up from 44% a year earlier. Both figures describe what general counsel said about their own teams. The comparison comes from the General Counsel Report that FTI Consulting and Relativity put out for 2026, a study that Anthropic's guide "Claude for the legal industry" draws on in its foreword.